The background job at a semiconductor-design tools vendor looks for new reports of flagged Claude messages and for nothing else. A reviewer points out that a follow-up question about an already answered report would never appear in it.

The reviewer is right. Under Enterprise Frontier Safeguards (beta), a report is a Safety Case, and a valid response closes it. Anthropic may still need more information about that response, and it has two ways of asking: it sends a Safety Notice, or your Anthropic account team contacts you.

Safety Notices can be polled for, so the developer should have the job poll for them alongside new Safety Cases. The second route involves a person, so whoever hears from the account team needs to know where to forward the question. The original response stays as sent, because it can't be changed or added to.